**I thought a Claude Code plugin wouldn't load without a manifest file. Where does it go, and what belongs in it?**

The manifest is actually optional. If you omit it, Claude Code still finds the plugin's components by directory convention. When you do include one, it lives at `.claude-plugin/plugin.json` inside the plugin's folder and holds the name, version, description and author:

```json
{
  "name": "svg-splitter-review",
  "version": "0.1.0",
  "description": "Reviews the SVG Splitter repo",
  "author": {
    "name": "Lewis Menelaws"
  }
}
```

Within the manifest, only `name` is required.